Who makes sure that Claude's requests reach only tunnels an organization owns? The same party checks the proxy's server certificate against the organization's certificate authority (CA) ahead of sending any request, and it limits tunnel access so that it alone can send requests. For a Claude Enterprise MCP tunnel, these three duties belong to Anthropic under the shared responsibility model.